**Worked Example: Building Next Year's Budget with Claude Fable 5 in Claude Cowork**

Anthropic uses a budgeting project to explain why Claude Fable 5 suits Claude Cowork, its agentic AI system for knowledge work. The job is to build next year's budget from this year's actuals.

**The steps.** Claude gets access to the spreadsheets and reads them, pulls the run rates, projects each line, reconciles the projections against targets, and writes the summary.

**The risk.** Each step builds on the last. If a run rate is misread near the beginning, the error flows into every later projection.

**The model.** Anthropic says Claude Fable 5 has a wide lead over its other models on long, complex tasks. It plans the workflow first and checks results during the run, so it can spot the misread figure and fix it while the job is still under way. There is a trade-off: Claude Fable 5 thinks for longer and uses more of the usage limits. Anthropic says that may be worth it on work that is time-consuming or costly to get wrong, and it recommends saving the model for one's most important work, particularly jobs involving multiple tools and a series of judgment calls.

**The effort setting.** For complex or multi-step projects that Claude is expected to complete from beginning to end, Anthropic advises higher effort, at which Claude Fable 5 plans more up front and checks in more throughout. Lower effort is faster and is suggested for tasks needing frontier judgment without deep exploration, such as agentic runs of many easy steps or results that are easy for Claude to check. In testing that Anthropic reported on July 16, 2026, Claude Fable 5 at lower effort often matched or exceeded earlier models at their highest effort levels.